**Checking which Slack workspaces are set up for Claude Tag**

An organization can see which of the Slack workspaces it owns are set up for Claude Tag, sorted with the latest `created_at` at the top. To check just one, the caller supplies its Slack identifier as `slack_workspace_id`, and an empty `data` shows that it is not set up. Workspaces belonging to a connected Slack Enterprise Grid behave differently, answering 404 until they are set up. Anthropic's beta API offers all of this through List Slack Workspaces, `GET /v1/organizations/claude_tag/slack_workspaces`.